The hookify plugin provides four commands. `/hookify` creates hooks, either from an analysis of the conversation or from explicit instructions. `/hookify:help` shows help on how the plugin works. `/hookify:list` lists all configured hooks. `/hookify:configure` lets the user enable or disable existing hooks interactively. The three helper commands are written with a colon after the plugin's name.